`credential_auth_required` arrives with a `400` when a Claude Tag API credential update lacks the secret it needed (beta, Claude Enterprise only). Two kinds of update need it: one that makes the credential match requests it previously didn't, for example by adding or replacing a host, and one that alters an `auth` setting like `scope` or `token_endpoint`. Send `headers`, with all headers and their values, for `bearer`; `username` and `password` for `basic`; `key` for `gcp_service_account_key`; `private_key` for `oauth2_jwt_bearer`. What you send overwrites the stored secret.